**Finding out why Claude Code configuration isn't taking effect**

When a skill file is broken, a hook matcher never matches anything, or a permission setting is ignored, Claude Code can name the problem. Version 2.1.327, dated November 17, 2026, began listing these in `/status`, together with broken agent, command and output style files, keybinding errors and a sandbox that is unavailable. For a value that is overridden by other settings, that release added a note on the affected row of `/config`.